A yoga studio's class-pass site wants returning members who log in with Claude to land in their existing profiles. The developer would like the site's authentication library to do the matching by address.

Sign in with Claude (beta) sets rules that a library must follow before it links accounts by email, because a loose match could let a user into another person's account. After looking up accounts by the ID token's `email` claim, each returned address is compared with the claim:

1. Lowercase only the letters A to Z in both addresses. A built-in case function is unsuitable, since it might change other letters too.
2. Require the whole addresses to be identical, keeping dots and anything after a `+`.

So `Ana@example.com` matches `ana@example.com`, while `ana+yoga@example.com` does not. An account with a differing address stays unchanged, and the app must not upsert on the address.